**Worked example: trusting pushes to `main` with Workload Identity Federation**

A team wants CI runs on the `main` branch of `your-org/your-repo` to call the Claude API. They use Workload Identity Federation (WIF), in which GitHub Actions identity tokens are exchanged for Anthropic access tokens, and this example sets up the Anthropic half.

An engineer opens the Workload identity page of the Claude Console at `platform.claude.com/keys/workload-identity`, clicks **Connect workload**, and picks the **GitHub Actions** tile. The wizard then guides three tasks: registering the issuer, creating a service account, and creating a federation rule. The values below would be the same if the team sent them to the Admin API.

First comes the federation issuer, which records where the tokens come from:

```json
{
  "name": "github-actions",
  "issuer_url": "https://token.actions.githubusercontent.com",
  "jwks": { "type": "discovery" }
}
```

Discovery mode fits because GitHub's OIDC discovery document and its JWKS (the published key set) are both public. When GitHub rotates its keys, Anthropic picks up the new ones automatically.

Next is the federation rule, which states which runs are trusted and which service account they target:

```json
{
  "name": "gha-main",
  "issuer_id": "fdis_...",
  "match": {
    "subject_prefix": "repo:your-org/your-repo:ref:refs/heads/main",
    "audience": "https://api.anthropic.com",
    "claims": {
      "repository_owner": "your-org"
    }
  },
  "target": {
    "type": "service_account",
    "service_account_id": "svac_..."
  },
  "workspace_id": "wrkspc_...",
  "oauth_scope": "workspace:developer",
  "token_lifetime_seconds": 600
}
```

The `match` block sets three conditions: a subject prefix for `main`, the audience `https://api.anthropic.com`, and a `repository_owner` claim of `your-org`. Outside that block, the rule names a workspace, uses the scope `workspace:developer`, and sets a token lifetime of 600 seconds.